# Prompt review: repurposing a webinar in Claude Cowork

A content writer has a webinar transcript and slides in a folder that Claude Cowork can access, and proposes this prompt:

```
Write some marketing content from this webinar.
```

**Comment 1: no formats are named.** Listing the outputs tells the skill which channels to write for. With "blog post, LinkedIn thread, three social posts" in the prompt, one insight can become a 1,000-word article with H2 headings for the blog and a seven-part, hook-first sequence for the thread.

**Comment 2: nothing points to the brand's voice.** The skill already knows generic marketing register. Saying where the published posts live, such as HubSpot, sends Claude to read them through the HubSpot connector and mirror their sentence length and structure.

**Suggested revision:**

```
Draft a blog post, a LinkedIn thread, and three short social posts from this webinar. Match the voice of our recent HubSpot posts, and lead each piece with the strongest point from the talk rather than a recap of the agenda.
```

The revision settles both comments and adds an instruction about openings: every piece starts from the talk's best point instead of walking through the agenda.

**Optional improvements.** The writer can place an example they like in the working folder, and Claude matches its structure and voice. They can also append "draft three versions with different angles" to the prompt, then choose the version that works best or combine the strongest lines from each.